So that Anthropic can identify your proxy, a Claude Enterprise MCP tunnel keeps a signed credential that runs out every 90 days, called the server certificate. Who arranges its renewal depends on the deployment: you do with Docker Compose, and the chart does with Helm. Its signer runs out after 5 years and is replaced by you, using a new setup token from an Owner. That signer is the tunnel's certificate authority (CA). These terms apply to certificates that the setup component created.